Ski season is over, and the developer of a resort concierge bot wants to put the winter notes away until December, then switch them back on. A separate set of notes, for a lift that was permanently closed, should simply stop changing.

Claude Managed Agents (beta) keeps such notes in memory stores, its persistent cross-session memory. ArchiveMemoryStore suits the closed lift's store only:

```http
POST /v1/memory_stores/{memory_store_id}/archive
anthropic-beta: agent-memory-2026-07-22
```

Archiving is one-way, since no unarchive operation exists. After it, the store can't be written to and can't be attached to new sessions. API reads, deletes and redaction continue to work, so staff can still look up the lift's history or remove entries.

The winter store should stay unarchived. The developer can leave it out of `resources[]` when creating summer sessions and attach it again in December.